**Worked example: filing a bug through `tres-request-skill-update`**

Suppose a user of the TRES Finance plugin for Claude Code says that `tres-recon-gaps`, the plugin's skill for resolving reconciliation gaps, stopped with an error. The case is hypothetical, and it shows how the feedback skill `tres-request-skill-update` tells Claude to handle such a report.

*Questions.* Because this is a bug report, Claude is directed to find out what the user saw, what they expected in its place, and what they were doing at the time, so that the problem can be reproduced. It also asks for the text of any error message and a specific example: a tx hash, a wallet address or the input used. Had the complaint concerned wrong data from the TRES MCP, the questions would instead be which MCP tool or query was involved, what it returned and why that was wrong, what was expected, and which query or identifiers the user supplied.

*Description.* The answers are not to be pasted in as question-and-answer pairs. The skill asks for a clear, readable narrative that opens with the most important point and retains the tx hashes, error messages and specific steps, since such details make feedback actionable.

*Headline.* The `headline` argument of the TRES MCP tool `save_ai_conversation_feedback` is a summary of at most 80 characters with a category prefix, for example:

```
[Bug] tres-recon-gaps stops with an error
```

The other prefixes are `[Feature]`, `[Improvement]`, `[New Skill]`, `[MCP Issue]`, `[Praise]` and `[Feedback]`.

*Tags.* The `tags` array always holds `"plugin-feedback"`, then a category tag, then the skill name where one applies:

```
["plugin-feedback", "bug", "tres-recon-gaps"]
```

A different category would use `"feature"`, `"improvement"`, `"new-skill"`, `"mcp-issue"`, `"praise"` or `"general"` in place of `"bug"`.